**Do I have to write JSON Schema for every tool?**

*I was under the impression that MCP tools always need a full JSON Schema for their inputs. Is that the case with the `tool()` decorator in the Python Agent SDK? It's a lot of typing.*

It isn't required. The `input_schema` parameter of `tool()`, which defines a tool's input parameters, accepts three forms. The recommended one is a simple type mapping, a dict from field names to Python types:

```python
{"text": str, "count": int, "enabled": bool}
```

JSON Schema format is the second form, and it is intended for complex validation. A TypedDict class is the third, giving you a typed schema whose `NotRequired` keys are left out of `required`. Start with the simple mapping unless you need what one of the other two offers.